A reviewer of the `ant` CLI who sees an unchecked API response, absent client-side validation, or no runtime type check on input that the caller's types already cover leaves it alone and does not propose a check for idiom or robustness. A missing check is reportable only when the value decides a security or permission question, or when reading into a possibly non-object error body would otherwise throw (the fields read still pass through as-is). Reviewers likewise skip anything an application can do to its own process, credentials or telemetry. These limits come from the "Don't report these" list in REVIEW.md of anthropics/anthropic-cli.